# Case study: reorganizing an Anthropic Terraform provider configuration without archiving anything

In this hypothetical case, a platform team had one large configuration for its Claude Platform resources and wanted to tidy it. The requirement was that no resource be archived along the way.

The team began by moving several `anthropic_workspace` resources into a new module. `terraform init` failed at once, with Terraform searching for `hashicorp/anthropic`. The module had no provider source of its own. Every module that uses the provider's resources or data sources must declare `source = "anthropics/anthropic"` in its own `required_providers` block, and adding that line fixed the failure.

Moving the workspaces changed their addresses, so the team wrote `moved` blocks, which change an address and leave the object unarchived. One engineer tried to use the same mechanism to turn a workspace into an `anthropic_beta_workspace`. The plan stopped with `Unable to Move Resource State`, since a `moved` block can't change a resource's type. The team took that conversion out of the change and planned to follow the separate steps on the `anthropic_beta_workspace` reference page of the Terraform Registry.

Another workspace was passing to a different group, and this configuration had to stop managing it. The team replaced its resource block with a `removed` block containing `lifecycle { destroy = false }`, so Terraform let go of the workspace without archiving it.

The production workspace stayed under management. Because a mistaken plan must never archive it, the team added `lifecycle { prevent_destroy = true }` to its resource block before applying the reorganization.